# Four mistaken beliefs about MCP tunnel errors

Operators of Claude Enterprise MCP tunnels can lose time to assumptions that sound reasonable. Each one below is paired with the actual behavior.

**"An archived tunnel can be brought back."** Archiving is permanent. A tunnel client pointed at an archived tunnel logs `invalid credential`, and the way forward is a new tunnel created with the Helm setup or the Docker Compose setup.

**"`invalid credential` always means I mistyped something."** The message has causes outside your configuration. It appears when your plan or compliance configuration rules out tunnels, which only a conversation with your Anthropic account team can address. It also appears on a research preview tunnel for chart 2 or earlier, marked "This is a beta tunnel", and that tunnel needs the upgrade from research preview.

**"`is below minimum supported version` just means install the newest release."** That holds for most tunnels. The exception is a research preview tunnel running a release before 3.0.0, which must follow the upgrade from research preview instead.

**"When Helm says `chart reference digest mismatch`, the registry's digest is the right one."** The digest in the error can belong to a chart that was replaced, so it must not be copied into your command. The trustworthy references are your own records and the MCP tunnel releases page; compare both the chart version and the digest with them. When both match, report it to your Anthropic account team. If a change can't wait, delete `:<chart-version>` from the chart address and retain the digest that you already verified.